A QA analyst at an HR software company is building a mock server so that tests can run offline. She needs realistic JSON for the call that fetches one customer's record from the Claude API.

The example 200 response of the Claude API's Get User Profile endpoint (`GET /v1/user_profiles/{user_profile_id}`) gives her a model. It is a user profile, the record of an entity that a platform serves, and it has eleven top-level fields: `id`, `access_type`, `created_at`, `enforcement_actions`, `enforcement_status`, `external_user_details`, `metadata`, `name`, `programs`, `type` and `updated_at`. Four of them carry these example values:

```json
{
  "access_type": "application",
  "enforcement_actions": [],
  "enforcement_status": "unrestricted",
  "type": "user_profile"
}
```

Her fixture can include all eleven keys, with `enforcement_actions` as an empty array, as in the example.